"Where does the permission pop-up appear?" asks the manager of a flower wholesaler, watching an agent click through the cooler-inventory program. None appears, and every click goes straight through.

The Claude SDK computer toolset, in beta for Python and TypeScript, includes no human approval step. The SDK asks no one. It runs each call that the developer's `confirm` callable approves, and when no `confirm` is passed it runs every call, clicks included. A driver (the class operating the desktop) that has no active `type`, `key`, or `hold_key` tool can be constructed without one.

To involve a person, the developer supplies both the callable and the prompt. Here `askUser` is a function the developer writes, and `ctx.member` is the tool's name:

```typescript
const desktop = new MyDesktop(display, {
  confirm: (ctx) => askUser(`Allow the "${ctx.member}" tool?`)
});
```

This version asks before every call that the driver runs.